**What AI helps with and what stays human in "AI as an Engineering Leadership Multiplier": a comparison**

The claude.com webinar "AI as an Engineering Leadership Multiplier" is a guest lecture featuring Sudheer Anne of Stripe, and the views expressed in it are the speakers' own rather than Anthropic's. Its listed learning goals fall into two groups. Three describe work that an engineering leader can do with AI, and one describes what the leader keeps.

**Work done with AI**

- *Synthesis.* A leader uses AI to rapidly condense complex technical, organizational, and business context. The output is the key decisions, risks, and open questions that require attention.
- *Thought partnership.* To improve decision quality, a leader treats AI as a thought partner, which here means using it to pressure-test decisions, challenge assumptions, and surface alternatives.
- *Repeatable workflows.* A leader looks for leadership tasks that recur and identifies those that can become repeatable AI-assisted workflows, which the listing says compound over time.

**Work the leader keeps**

The fourth goal is to apply AI without surrendering the parts of leadership that still call for human judgment, accountability, trust, and authentic communication. The session's summary frames the same boundary as using AI as a leadership multiplier without outsourcing judgment, accountability, or the human work of leadership.

**How the two groups relate**

Decision-making appears on both sides. AI is used to bring key decisions to a leader's attention and to test them, while judgment and accountability are among the things the session says are not outsourced.